A meal-planning assistant rewrites its system prompt on each turn to insert the current pantry contents, and it trims old messages to keep requests short. After the developer moves it from Claude Fable 5.1 to Claude Fable 5.2, some mid-conversation requests come back with a 400 error.

The prefix check is the thing to investigate. It concerns the earlier part of a request: `system`, `tools` and previous messages. On Claude Fable 5.2 (`claude-fable-5-2`) and Claude Mythos 5.2 (`claude-mythos-5-2`), a request that fails this check while `prefix_mismatch_behavior` is unset gets a 400 error, and that holds on every account. It is one of four changes from Claude Fable 5.1 that can break code.

Anthropic's advice is to check, before switching models, whether the code changes `system`, `tools` or earlier messages. For this assistant, the pantry insertion and the trimming are both places to review.